**Which bash tool does the orchestration mode example use, and whose machine runs the commands?**

*I assumed it was a custom tool executing in some hosted sandbox.*

Neither assumption holds. Anthropic's orchestration mode example for the Claude API uses the Anthropic-defined `bash_20250124` tool, and that tool is run locally, so commands execute wherever you run the script. The Python file includes two related constants, one for the bash timeout in seconds and one for the character cap on tool results:

```python
BASH_TIMEOUT_SECONDS = 60
TOOL_RESULT_MAX_CHARS = 8000
```

These are values defined at the top of the example file, next to the effort level and fan-out limits, so you can see and edit them when you adapt the code.